**Briefing: three Claude Enterprise features made generally available on October 28, 2026**

*What was announced.* An Anthropic article dated October 28, 2026 said that smart reports, in-app surveys, and pooled group budgets were generally available for Claude Enterprise. Availability differs by configuration, including for organizations with a HIPAA configuration and for those using customer-managed encryption keys. Anthropic pointed readers to its Help Center for eligibility and detailed setup steps.

*Anthropic's reasoning.* According to the company, members of many organizations had already identified the unique work that Claude can unlock, and the next step was to expand that work to every team. It gave each feature a part in that effort:

- Smart reports reveal what the work is and where it is happening.
- In-app surveys collect members' feedback on how Claude enables them to do new work.
- Pooled group budgets allow admins to set a single shared budget for each team.

*The visibility side.* A smart report surfaces what a team gets done with Claude along with what that work costs. It then shows how the work can become repeatable workflows, so that other parts of the organization can do the same thing.

*The spending side.* A pooled group budget is one monthly budget shared by a whole group. The problem it addresses is uneven use: a heavy user may reach an individual limit early in the month while colleagues leave budget unspent. With a shared pool, Anthropic says, people who use Claude heavily are less likely to end up in that position.